**Private CAs and key source choices at issuer registration**

An identity provider whose TLS certificate comes from a private certificate authority can still be registered for Workload Identity Federation on Claude Platform: supply the optional `ca_cert_pem` string. It is accepted in the two modes where Anthropic fetches keys, `discovery` (used by default) and `explicit_url`. The third mode is `inline`. One mode is chosen per issuer, and fields from different modes can't be mixed. These settings, which govern how Anthropic obtains signature verification keys, live in the issuer's `jwks` field.